A technical writer is halfway through typing a follow-up instruction to Claude Code when Claude needs her approval for a command. She expects to answer at once, but the request holds back while her half-written text sits in the input.

This is intended behavior. Claude Code 2.1.339 (December 7, 2026) changed permission prompts, and also the questions Claude asks, to wait while you have an unsent message. She has three ways to get to the prompt and answer it:

- Send the message.
- Clear the message.
- Stash the message with Ctrl+S.

Any one of the three is enough. If she is unsure whether her installation includes this change, `claude --version` shows the installed version.